Five Slack channels at a fintech company share the same three payment repositories, while a sixth channel needs one experimental repository that nobody else uses. The Claude Tag admin assumes every repository must first go into a group, and begins creating a group with one item in it.

That isn't required. In Claude Tag admin settings, the GitHub page, a bundle's page, and a workspace's or channel's own page each offer the repositories that the Claude GitHub App's installations reach. A repository that no bundle holds yet can therefore be granted directly.

For the sixth channel, the admin picks the experimental repository for that place on the GitHub page. For the five payment channels a bundle fits, since it gives a group of places the same set of repositories. Granting requires the **Owner** role or the **Claude Tag Admin** permission.